CLUE Triage, the first-pass alert component of Anthropic's CLUE security platform, changed both false positives and coverage, according to Anthropic. Before it, roughly one in three alerts turned out to be false positives, and that rate dropped to 7%. Lower-confidence signals used to go unexamined because there wasn't time. CLUE Triage now processes every incoming alert with enrichment, meaning added context from internal systems, and batch processing handles thousands of signals that would previously have been noise in a dashboard.